**Q: When I call `/v1/messages` with a customer's Linked billing access token, I still need to add `anthropic-user-profile-id` and `billing_policy` so the charge goes to them, don't I?**

Neither is required. With Linked billing in the Claude Platform OAuth beta, a customer's OAuth access token can bill only that customer, and on `/v1/messages` and `/v1/chat/completions` the token is enough by itself to do so. You can leave out both the `anthropic-user-profile-id` header and `billing_policy`. Send the token as a bearer token in the `Authorization` header without an `x-api-key` header, or pass it to the Anthropic Python SDK as `anthropic.Anthropic(auth_token=customer_access_token)`, and write the rest of the request as usual.